**Q: Skill Creator plugin: just one skill inside?**

Yes. Under "What's included," the Claude marketplace listing for the Skill Creator plugin shows a single item, labeled as a Skill and named `skill-creator`. Its description opens with "Create new skills, modify and improve existing skills, and measure skill performance." That one skill handles all three jobs, so creation, improvement and measurement are not split across separate components in the listing. The description of `skill-creator` also says when to use it, including when users want to create a skill from scratch, edit or optimize an existing skill, or run evals to test a skill.